An external auditor receives a crypto accounting export from a client and may only read the top of whatever summary he gets. He wants the serious problems first and the background later. The tres-report-analyzer skill in the TRES Finance plugin for Claude Code, which summarizes TRES Finance report files (XLSX), instructs Claude to present findings in order of importance, in four parts:

1. Red flags, if there are any.
2. Key metrics.
3. Notable items.
4. Action items, if there are any.

The first and last parts are conditional: the skill marks both red flags and action items with "(if any)", so a report with no problems need not show them. Because the order follows importance, the auditor meets any failed checks or large discrepancies before the headline totals, and the list of things to investigate or fix comes at the end of the findings.